Must a developer pick between subagent delegation, dynamic workflows and an advisor when defining an agent in the Claude Managed Agents beta? No. The same agent may assign tasks to subagents, write a program that runs many agents in the background, and ask an advisor model for guidance. A developer who wants only some of these can switch the rest off individually. The setting that allows the mix is the `multiagent_20261001` type of the `multiagent` block, available everywhere the feature runs except Amazon Bedrock.